To let Claude Code self-hosted runner pods on Kubernetes reach nothing but the self-hosted Agent Proxy (public beta), use a NetworkPolicy with one egress destination, the proxy's IP address on TCP 8443, and one ingress source, monitoring on TCP 8080. Pods fall under it by carrying the label `egress: agent-proxy`.

```yaml
apiVersion: networking.k8s.io/v1
kind: NetworkPolicy
metadata:
  name: claude-runner-egress
  namespace: claude-runners
spec:
  podSelector:
    matchLabels:
      egress: agent-proxy
  policyTypes: [Ingress, Egress]
  ingress:
    - from:
        - namespaceSelector:
            matchLabels:
              kubernetes.io/metadata.name: <monitoring-namespace>
      ports:
        - port: 8080
          protocol: TCP
  egress:
    - to:
        - ipBlock:
            cidr: <proxy-ip>/32
      ports:
        - port: 8443
          protocol: TCP
```

This policy, `claude-runner-egress`, is saved as `runner-egress.yaml`. A shell that has cluster access applies it:

```bash
kubectl apply -f runner-egress.yaml
```